Ask Analytics, the connector that links Claude to Rystad Energy's analytics library, searches that library by query to find relevant documents. Date filters can be applied to the search, but they are optional. For the documents it finds, the connector returns their key content and their metadata.